The control a developer uses tells the two Claude thinking modes apart. If the control is `budget_tokens`, set manually on an earlier Claude model, the mode is called extended thinking. If the model itself determines how much to think, and the developer steers it through the effort parameter, the mode is called adaptive thinking. The second description is the one that fits Claude Opus 4.7.